An engineer's review and merge was the last step of incident response at Insight Health, as Anthropic reported in September 2026. Before it, two agents queried production data, looked at code, recent deploys and past tickets, posted progress in the Slack thread, then opened a draft pull request and watched the tests. One was Zeus, which Insight Health built on the Claude Agent SDK. The other had channel memory, so it could spot that a new complaint was a known issue with a fix pending, recall weeks-old investigations, and follow standing instructions without prompting. That agent was Claude Tag, Anthropic's beta Slack teammate.